An artifact that a Claude Compliance API client fetched successfully last month may be unreachable today for one of three reasons: someone issued a Compliance API delete call, a retention policy removed it, or a user deleted its chat in claude.ai. The third reason applies to files and artifacts only. The visible sign is a 404 whose message names the resource or resource type. Because deletion through this API cannot be reversed, that response on a previously known ID usually means the content is gone.